**Running total over sequential queries in TypeScript**

*Looping over prompts, one fresh `query()` each, no resume. Cleanest way to total the cost with the TypeScript Claude Agent SDK?*

Keep one variable per call, overwrite it, and add it after the try/catch:

```typescript
import { query } from "@anthropic-ai/claude-agent-sdk";

const prompts = ["Summarize the architecture", "List exported functions"];
let totalSpend = 0;

for (const prompt of prompts) {
  let callCost = 0;
  try {
    for await (const message of query({ prompt })) {
      if (message.type === "result" && message.total_cost_usd > 0) {
        callCost = message.total_cost_usd;
      }
    }
  } catch (error) {
    console.error(`Call failed: ${error}`);
  }
  totalSpend += callCost;
}
```

Overwriting matters because a call can yield several results, each holding the call's running total, so summing them overcounts. The `> 0` check stops a zeroed result from a crash from replacing a real value. Adding after the catch keeps the cost of calls that ended in an error result. `totalSpend` is a client-side estimate.